An indie developer is adding a "connect your Zoom account" button to a note-taking app and needs to tell Zoom what the app may see once a person signs in.

For User OAuth and Device Flow, the Zoom plugin's OAuth skill (Anthropic's knowledge-work-plugins repository) says scopes are requested during authorization, as a space-separated `scope` parameter on the authorization URL:

```javascript
const authURL = new URL('https://zoom.us/oauth/authorize');
authURL.searchParams.set('response_type', 'code');
authURL.searchParams.set('client_id', CLIENT_ID);
authURL.searchParams.set('redirect_uri', REDIRECT_URI);

// Request specific scopes (space-separated)
authURL.searchParams.set('scope', 'meeting:read user:read recording:read');
```

The person then sees a consent screen under the app's name listing those permissions: "View your meetings (meeting:read)", "View your profile (user:read)" and "View your recordings (recording:read)". Below the list are two buttons, Deny and Authorize.